A coding agent or a workflow automation tool that calls Claude may want its end customers to pay for the Claude API usage themselves. Those customers can do so without sharing an API key, while staying on their existing Anthropic billing and choosing their own spend limits. The Claude Platform feature that makes this possible, in beta, is called linked billing.